**Inference hooks: which value do I dedupe on, and how old is too old for a request?**

Use the `webhook-id` header as your idempotency key. It uniquely identifies the delivery to your AI security server, the service Anthropic calls for a Claude Enterprise organization's Inference hooks, and it matches `request_id` in the body.

For age, read `webhook-timestamp`, a decimal string giving the Unix time in seconds at which the request was signed. Reject it when it differs from your server's clock by more than 5 minutes, or 300 seconds. Future timestamps count too, which is why this Python check on the header string `timestamp` uses `abs`:

```python
import time

def is_fresh(timestamp: str) -> bool:
    try:
        signed_at = int(timestamp)
    except ValueError:
        return False
    return abs(time.time() - signed_at) <= 300
```